**Q: What should I put in a Claude Design prompt for a new feature? "Make a settings page" feels too thin.**

Describe the screen, its sections and how they behave. A fuller version of your prompt:

"Design a new settings page for our SaaS app with sections for account, billing, notifications, and integrations. Include a sidebar nav and make each section expandable."

Behavior belongs in the prompt too. For a search experience, ask for filters, faceted results and a detail panel that slides in from the right when a result is clicked, and add "Make it clickable."

For a whole flow, describe the journey step by step. A free-to-paid upgrade could run from the dashboard's upgrade prompt through plan comparison, payment form and confirmation to the dashboard with premium features unlocked.